An online furniture shop runs a catalog-cleanup agent overnight. Nobody needs results before morning, so the developer hopes for a lower price in exchange for waiting. On the Messages API, that lower price is the Batch API discount, meant for tasks that aren't time-sensitive. The shop's agent, however, runs on Claude Managed Agents, and the Batch API discount does not apply to Claude Managed Agents sessions. Sessions are stateful and interactive, and there is no batch mode for them.

The developer should leave any batch discount out of the session estimate. Prompt caching multipliers do apply inside sessions, so caching repeated context can still lower the cost. Work that can be written as Messages API requests can go through the Batch API, where the discount exists.